The `me` keyword in the Zoom REST API takes the place of a `userId`, and its rules depend on the app type. According to the `build-zoom-rest-api-app` skill in the partner-built Zoom plugin (anthropics/knowledge-work-plugins), user-level OAuth apps must use `me` instead of a `userId`, or they get an invalid token error. Server-to-Server OAuth apps must not use `me` and must provide the actual `userId` or email. Account-level OAuth apps can use either `me` or `userId`.